**Odd thing in our logs: a single self-hosted Claude Code session has sent us three different tokens today. Is something wrong?**

That's expected. Anthropic issues session tokens for Claude Code self-hosted environments (public beta on Team and Enterprise plans) with a four-hour lifetime by default and eight hours at most. Before a token expires, the runner refreshes it and pushes the new value of `CLAUDE_CODE_SESSION_ACCESS_TOKEN` to the session. Subprocesses that Claude starts after the refresh inherit the new value.

As a result, one session can present several distinct valid tokens to your service during its lifetime. Verify each one as it arrives, and reject any token whose `exp` claim is in the past.